No JSON payload is sent when curl adds a workspace to a telemetry destination's list on the Claude API, since the URL already names both the destination and the workspace:

```bash
curl https://api.anthropic.com/v1/organizations/telemetry_destinations/$DESTINATION_ID/workspaces/$WORKSPACE_ID \
    -X POST \
    -H 'Content-Length: 0' \
    -H 'anthropic-version: 2026-10-21' \
    -H "Authorization: Bearer $ANTHROPIC_API_KEY"
```

The `Content-Length: 0` header marks the empty body, and `$ANTHROPIC_API_KEY` goes in the `Authorization` header. This request invokes the beta endpoint Add a Telemetry Destination Workspace.